Which identity providers may vouch for a workload, and what do their tokens map to? Workload Identity Federation on Claude Platform answers these two questions with separate Admin API resources. Allowing an OIDC identity provider's tokens to assert workload identity for the organization means registering it as a federation issuer, whose ID starts with `fdis_`. Mapping those tokens to service accounts (non-human identities) and scopes is the job of a federation rule, whose ID starts with `fdrl_`. Calls to either set of endpoints need an `org:admin` access token, and Admin API keys aren't accepted there.